`mcp__claude_ai_Apollo_MCP__apollo_people_bulk_match` enriches the top leads in the fifth step of the `/apollo:prospect` skill, part of the Apollo plugin for Claude Code and Cowork. Each person is identified by `first_name`, `last_name` and `domain`, and `reveal_personal_emails` is set to `true`. The skill enriches up to 10 leads per call and splits a longer list into multiple calls. Before running the tool, Claude must tell the user exactly how many credits will be consumed.